A logistics company's IT director, Tomás, is drawing up a plan against deceptive attacks. His whiteboard shows three gaps: the systems that scammers set up outside the company, the mail that arrives in employee inboxes, and the staff and AI agents who might fall for a trick. He asks which tool has an answer for each.

Doppel, a social engineering defense platform powered by Claude, combines three defenses that line up with his board. Its Claude Marketplace listing assigns each one a job. Digital Risk Protection dismantles attacker infrastructure. Email Security defends the inbox. Human Risk Management hardens the people and agents that attackers target. By the listing's account, then, Tomás would place Digital Risk Protection against the outside systems, Email Security against incoming mail, and Human Risk Management against the risk that a person or agent is deceived.